# Adding a model to a Claude API route: three capability questions

Before a new model takes turns in conversations that replay `thinking` blocks, record three facts about it. The baseline stays constant: every model gets the same `messages` with thinking blocks intact, and the beta header and `block_binding` field remain on the request across each switch.

**1. Which `thinking` configuration does it accept?** A rejected configuration yields a 400 from request validation, and the error text names the field. That sets it apart from a binding failure, so the history is not at fault. Keep `messages` as they are, and choose a `thinking` setting and message shapes that each model in the route accepts.

**2. Does that `thinking` type allow `block_binding`?** The object is accepted wherever the type allows it, which on every model that runs the check means `adaptive`.

**3. Does it accept mid-conversation `role: "system"` messages?** The Mid-conversation system messages page lists the models that do, and Claude Sonnet 5 is an example of one that is not listed. `tool_addition`, `tool_removal` and `clear_at` go with these messages, so an unlisted model accepts none of them.

A "no" to the third question creates the only exception to identical `messages`. Filter at request time and leave storage untouched, as in this Python helper:

```python
def messages_for(history, accepts_system_messages):
    if accepts_system_messages:
        return history
    return [m for m in history if m["role"] != "system"]
```

For the filtered model, put the instructions and tools that are still in force into its top-level `system` and `tools`. The next model that accepts system messages receives the complete stored history. If a request-pair diff flags the switch and these omitted messages are the only difference, no fix is needed.